**Empty stub implementations in the Zoom plugin's Windows Meeting SDK guide**

An empty stub is a method definition with no working code in its body. The Windows Meeting SDK guide in the partner-built Zoom plugin (`anthropics/knowledge-work-plugins`) says a required pure virtual callback can be written this way when its functionality is not needed. It gives two examples: `onLogout()`, which never fires when the app does not use user login, and `onAICompanionActiveChangeNotice(bool bActive)`, for an app that does not care about AI Companion status.

```cpp
void AuthServiceEventListener::onLogout() {
    // We're not using user login, so this never fires
    // Empty implementation is fine
}

void MeetingServiceEventListener::onAICompanionActiveChangeNotice(bool bActive) {
    // We don't care about AI Companion status
    // Empty implementation is fine
}
```